Claude Fable 5.2, Claude Mythos 5.2, Claude Fable 5.1, and Claude Mythos 5.1 bill a prompt cache read at 0.025x the input price. A write to the 5-minute cache costs 1.25x the input price. When a change invalidates the cache, the affected part of the prefix switches from the read rate to the write rate, which at list prices is 50 times higher on these four models. Read prices differ by model, so the 50x multiple does not carry over to other Claude models.